Prompt caching in the Claude API is most effective for applications with consistent tool schemas across requests, stable system prompts, and multiple requests that share similar context. The cache lasts 5 minutes by default, refreshed on each use, and a 1-hour option is available at additional cost. Given those lifetimes, the feature is designed for relatively frequent API usage rather than long-term storage.